A vendor's link is the correct starting point in one situation: the company uses Claude in a software vendor's product, like a coding assistant or customer support tool, and that vendor asked it to apply for zero data retention or Enterprise Frontier Safeguards (EFS, in beta). With no such request, the company follows "Apply for Enterprise Frontier Safeguards" instead. A company that Anthropic approved earlier files nothing new: it links its organization and moves on to finishing setup.